About 710 people, as of June 1, had been trained in Claude Code and Claude Cowork by a firm whose lead AI engineers are former teachers. The firm is Blank Metal, and the count comes from its Chief Revenue Officer, Elli Rader; Anthropic's customer Q&A rounds it to more than 700. Rader added that much of the team comes from edtech, having built tools and products that she said have taught millions of people.